The key `disable_parallel_tool_use`, set to `true`, caps a Claude API response at a single tool call. It is written inside `tool_choice`, the request parameter that controls when Claude uses tools, and every `tool_choice` value is allowed to include it. Without the key, the default applies, and Claude may ask for multiple tools in the same response.

```json
{"type": "auto", "disable_parallel_tool_use": true}
```

In this example `auto` leaves the decision about using a tool to Claude, and the added key keeps the count at one or none.